`app_deauthorized` is the webhook event that Zoom sends when a user removes an app. It is delivered to the app's Deauthorization Notification Endpoint URL. The zoom-oauth skill in the partner-built Zoom plugin for Claude notes a condition on who gets it: only public apps receive deauthorization webhooks, while private apps and dev apps do not.